After a metadata-only listing turns up a suspicious file in a Claude Managed Agents memory store, the public-beta text collection that persists across sessions, the next step is fetching that one file's text. No `view` argument is needed for this, since the single-memory read already uses `view="full"` by default, unlike the list call. The Python SDK method is `client.beta.memory_stores.memories.retrieve`, shown here with `memory_id` holding a `mem_...` ID:

```python
mem = client.beta.memory_stores.memories.retrieve(
    memory_id,
    memory_store_id=store.id,
)
text = mem.content
```